A Bundle's `capp_` ID alone is not enough to detach it from a Slack channel or workspace. The detach also needs the ID of the particular attachment, which the attach response supplies in its `id` field:

```json
{
  "type": "slack_channel",
  "id": "btgt_011CZkZpBv9yQd6wKhAr8MnU1CZkZwPd5fSj8tMxUr3ZcH",
  "slack_channel_id": "slch_011CZkZmRt4vNq8sHbYw2KdX",
  "created_at": "2026-10-19T16:21:44Z"
}
```

Here a Bundle means Claude Tag's named set of access for Claude, and the object above, which stands for a single attachment, is a Bundle target. Python SDK code that stores the response as `target` reads the value as `target.id`. The Claude Tag API is a beta that only Claude Enterprise organizations can call.